Every night, an online furniture shop starts an agent run that rewrites product descriptions. The developer assumed that the record of each run vanishes once the work is done, so she never wrote any cleanup step.

That assumption does not match Claude Managed Agents, the beta service the shop uses. The agent works within a session, where Claude autonomously uses built-in tools such as `read` and `write`. Sessions are stateful resources, and a session's transcript persists until you delete it. Finishing the night's descriptions therefore leaves the transcript in place. If she wants old transcripts gone, deleting them is her job, for instance as a step in the nightly routine. Managed Agents is also not eligible for zero data retention (ZDR), except for self-hosted Managed Agents under Legacy ZDR.